While connecting her credit union to Claude Desktop, a piano teacher is surprised when her web browser jumps to the front, and she considers finishing after her next lesson.

That jump is normal for Personal Finance, Claude's beta feature for linking banks (Pro, Max, and Ultra plans, US only). The bank sign-in happens in Plaid, a network that connects apps to banks, and Plaid opens in a different place on each platform:

- Web: a new window
- Claude Desktop: the default browser
- iOS: inside the app
- Android: a browser tab

Waiting until after the lesson is a bad idea. She should finish in Plaid within 10 minutes and then return to Claude right away. If her transactions aren't there immediately afterward, they can take a few minutes to sync.